**Our HTTP client treats 429 and 529 as fatal and kills any stream that sits idle for 10 seconds. OK for structured outputs on Claude Opus 5.6?**

Both settings need to change for structured outputs and strict tool use. The API can return 429 and 529 errors when it compiles a JSON output schema, so retry those requests rather than failing.

The idle timeout is too short as well. When you stream these responses from Claude Opus 5.6, output arrives in larger pieces, and up to 30 seconds can pass between events. A 10-second limit can cut off a stream during one of those gaps, so raise it to cover a 30-second pause.